# The workspace retention value as an algorithm

Self-hosted Claude Managed Agents has a retention setting for the `/workspace` files of idle sessions: `CMA_SANDBOX_WORKSPACE_KEEP` in `.env` on Docker Compose, or `dispatcher.retentionDays` in each sandbox values file on Kubernetes. During a database restore it is recorded, set to `0` before sandboxes start so that idle sessions don't lose `/workspace`, and put back later. The outline below is pseudocode, not a runnable script.

```text
RECORD
  read the usual value from .env or from each sandbox values file
  if rolling back:
      read the newer release's .env, or for each sandbox chart release run
      helm get values <release> --namespace <namespace>
  if the variable is exported in a terminal:
      record that value, and unset it where the servers were started
  if the value is a temporary 0 (pause, rollback, restore):
      record the value from before it
  if the value can't be found:
      record 0, unless certain that nobody set one

OVERRIDE
  write 0 in the files of the release being started; add the line if absent

PUT BACK
  wait until the usual limit has passed since the restore
  on some older releases, also wait for the next upgrade
  reset the idle time of sessions that you unpaused
  set each recorded value in the files of the release running then
  nothing recorded: remove the setting from .env; on Kubernetes keep 0
```

Each branch has a reason. An old release's files can omit the setting or carry an outdated number. An exported variable takes precedence over `.env`, so it is the value in effect. Sessions idle for longer than the limit lose `/workspace` once the limit returns, which is why idle times are reset first. Removing the line lets the Compose default apply, whereas `0` already is the Kubernetes default.